**Audit procedure: finding stale `BudgetTokens` settings in a C# codebase**

A solution that has called Claude through the Anthropic C# SDK across several model generations may still contain thinking budgets. A budget is a token allowance for the model's reasoning. Search for `ThinkingConfigEnabled`, note the model that each hit targets, and sort the hits into three groups.

**Group A: broken.** The target is Fable / Mythos 5/5.1/5.2, Opus 4.7+ or Sonnet 5+. Budget mode is removed on these models, so the call returns a 400. Fix these first.

**Group B: deprecated.** The target is Opus 4.6 or Sonnet 4.6, where the budget mode is deprecated. Schedule the same fix.

**Group C: correct generation.** The target is older than the 4.6 models, which is where `ThinkingConfigEnabled` belongs. Keep it and check two limits: `BudgetTokens` is 1024 or more, and it is below `MaxTokens`. With `MaxTokens = 16000`, a budget of 8000 passes, while 500 and 16000 both break a limit.

The fix for groups A and B is adaptive thinking, the recommended mode for Claude 4.6+ models, in which Claude decides dynamically when and how much to think:

```csharp
// before
Thinking = new ThinkingConfigEnabled { BudgetTokens = 8000 },

// after
Thinking = new ThinkingConfigAdaptive { Display = Display.Summarized },
```

Only that line of `MessageCreateParams` changes. `Thinking` accepts a `ThinkingConfigParam?`, and both classes convert to it implicitly, so no wrapper object is added or removed. The `Display` setting in the replacement opts in to summarized thinking text, which the group A models otherwise return empty by default.